**Q: In the dashed-line example from the Pitch Agent's pitch-deck skill, `cy="0"` is deliberate, right? I read it as what makes the line horizontal.**

Yes. The dashed-line example in the pitch-deck skill's PowerPoint XML reference (Pitch Agent plugin, anthropics/financial-services repository) sets the height, `cy`, to zero and the width, `cx`, to 5000000, which gives a horizontal line:

```xml
<p:spPr>
  <a:xfrm>
    <a:off x="500000" y="4500000"/>
    <a:ext cx="5000000" cy="0"/>
  </a:xfrm>
  <a:prstGeom prst="line">
    <a:avLst/>
  </a:prstGeom>
  <a:ln w="12700">
    <a:solidFill>
      <a:srgbClr val="E67E22"/>
    </a:solidFill>
    <a:prstDash val="dash"/>
  </a:ln>
</p:spPr>
```

The line's width comes from `<a:ln w="12700">`. These numbers are in EMUs, the unit PowerPoint XML uses for positions and sizes, and 12700 EMUs equals 1 point. The color `E67E22` is only a placeholder, and the reference says to replace such values with your template's brand colors.